**Q: Code Modernization plugin: who handles the brief, the verification file and the security findings?**

The README of Anthropic's Code Modernization plugin for Claude Code suggests a reviewer, and an action, for each of those three artifacts. `MODERNIZATION_BRIEF.md` goes to the approver, who steers execution by editing it. That works because later commands read the brief rather than the chat conversation. `VERIFICATION.md` goes to two people, the approver and a second engineer, who sign it. `SECURITY_FINDINGS.md` and the patch that comes with it go to a security engineer, and that engineer is the one who applies the patch.